**Plugin installation settings (Claude API, beta)**

Installation settings say which members an organization-owned Plugin is for, and three beta endpoints of the Claude API manage them. List Plugin Installation Settings lists them, most recently created first. Set Plugin Installation Setting sets or changes the setting for the whole organization or for one RBAC (role-based access control) Group. Remove Plugin Installation Setting removes the Plugin's own setting for the whole organization or for one RBAC Group.

```http
GET /v1/organizations/plugins/{plugin_id}/installation_settings
POST /v1/organizations/plugins/{plugin_id}/installation_settings/{target}
DELETE /v1/organizations/plugins/{plugin_id}/installation_settings/{target}
```